Blanket approval is the mistake to avoid when a Claude Managed Agents tool call is held for a decision: paused calls should never all receive `allow`, and a run that nobody is watching should reply `deny`. The reply comes from the code that loops over the session's event stream, which can ask a person or apply its own rule. Such pauses can occur under the permission policy named `auto`, which Ruby code sets in the agent toolset's `default_config`.

```ruby
{
  type: "agent_toolset_20260401",
  default_config: {permission_policy: {type: "auto"}}
}
```